**Our tuning loop already analyzes failures every round. What would a separate root-cause sort tell us that it doesn't?**

Two things, both out of the per-round analyzer's reach. In eval hill-climbing of a Claude-powered app, once the test score has failed to clear the noise band for two or three consecutive rounds, you spend one round bucketing every remaining train-split failure by root cause.

The first pattern this surfaces is the long tail: many small failure buckets, each costing one or two cases, which a worst-bucket-first analyzer never reaches. The second is mid-run grader drift: a rubric that is subtly wrong for one feature, or a canonical answer gone stale, visible as a feature that won't move. A one-shot breadth pass addresses the first, and re-reading the rubric addresses the second.